Someone in a third-party (3P) deployment who has a Bedrock-only Claude Code session in a terminal on an SSH host can carry it on from Claude Desktop. They open a new SSH session on Amazon Bedrock and continue the host's terminal session there, and a copy of that session lands on their own computer. The command for this is `/resume`, which Claude Desktop v6.28899.6 added on 2026-11-20.